**A colleague asked me for our "wrkspc" value on Claude Platform on AWS. What is that, and where do I look?**

They mean the workspace ID, which is written as `wrkspc_` followed by an alphanumeric identifier. It appears in two places: under **Workspaces** on the Claude Platform on AWS service page in the AWS Console, and in the Claude Console. The service page gets its sidebar, with **Home**, **API keys**, **Quickstart** and **Workspaces**, once the Anthropic organization setup is complete. At that point the AWS Console also prompts you to create a workspace. If nobody has created one yet, do that first, because the ID belongs to a workspace that you create.